**`starting_at` in the Claude Code Usage Report**

`starting_at` is the required query parameter of the Claude API's beta Claude Code Usage Report endpoint, `GET /v1/organizations/usage_report/claude_code`. It takes a UTC date written in YYYY-MM-DD format, matching the pattern `^\d{4}-\d{2}-\d{2}$`. Despite what its name might suggest, the value does not open a date range: the report returns metrics for that single day only.

```
GET /v1/organizations/usage_report/claude_code?starting_at=2026-07-01
```

This request returns Claude Code usage for July 1, 2026 in UTC, and for no other day.